`marketplace_updated` is recorded once on the Compliance API Activity Feed when a plugin marketplace's default installation setting changes in a Claude Enterprise organization. The change alters the organization-wide value of every plugin that inherits the default, yet no per-plugin events are recorded. The Plugins API sets this default through `POST /v1/organizations/plugin_marketplaces/{marketplace_id}`.